`bash_20250124` is the `type` value of the Anthropic-defined bash tool in the Claude API, and it is paired with the `name` value `bash`. The complete declaration is:

```json
{"type": "bash_20250124", "name": "bash"}
```

In Python, TypeScript, Ruby and cURL, this is passed as a plain object among the request's tools. Once the tool is declared, Claude can request shell commands, which the application runs locally.